Removing a service account as a member of a workspace through the Claude API takes a DELETE request addressed to that service account:

```
DELETE /v1/organizations/workspaces/{workspace_id}/service_accounts/{service_account_id}
```

Only an OAuth access token with the `org:admin` scope authorizes the call, whether it comes from `ant auth login --scope org:admin` or from a workload identity federation rule; an Admin API key is not accepted. The endpoint's name in the beta organization API is Delete Service Account Workspace Member.